A bioinformatician wants certain facts to reach Claude in each session: the genome build he uses, his sample naming rules and the cutoffs his group agreed on. He is uneasy leaving the selection of those facts to anyone but himself.

He has two ways to keep context between chats with Claude, and they differ in who does the choosing. With Claude's memory, the notes Claude takes and carries into later chats when the feature is on, Claude is the one that decides what deserves to be kept. The alternative is to manage the context himself, in a folder of files that Claude can open. Since he wants to pick the contents, the folder suits him: he writes the genome build, naming rules and cutoffs into files there. Keeping those files current then becomes his job.